**Q: I believe the beta Messages API has two separate tool search types, one BM25 and one regex, listed next to the web and advisor tools. Is that correct?**

That's correct. `BetaToolUnion`, the union of tool definition types in the Claude beta Messages API, includes two tool search tools: `BetaToolSearchToolBM25_20251119` and `BetaToolSearchToolRegex20251119`. The same union includes the advisor tool, `BetaAdvisorTool20260301`, and the web tools `BetaWebSearchTool20260318` for web search and `BetaWebFetchTool20260318` for web fetch. Other web tool versions are members too, such as `BetaWebSearchTool20260209` and `BetaWebFetchTool20260309`. Note the underscore in the BM25 type name, between `BM25` and `20251119`; the regex type name has none.